**Forward proxies, IP allowlists and firewalls with MCP tunnels**

On a network that uses a forward proxy, setting up that proxy comes ahead of installing the MCP tunnel stack for Claude Enterprise. An organization with an IP allowlist has a further task, which falls to an Owner: adding the egress address that belongs to the deployment or to the forward proxy. Every deployment also needs DNS permitted by the firewall, along with outbound TCP 443 traffic to the hostnames that MCP tunnels require.